**Doing a dependency review. What MCP libraries sit underneath Anthropic's client-side MCP helpers in C#, Go, PHP and Ruby?**

Each of those four Anthropic SDKs relies on a Model Context Protocol (MCP) library for its language, while the helpers convert between MCP types and Claude API types.

- **C#:** the helpers are in `Anthropic.Mcp`, and the MCP client comes from the official `ModelContextProtocol` package.
- **Go:** the `mcp` subpackage of the Anthropic Go SDK builds on the MCP Go SDK.
- **PHP:** the helpers use the official MCP PHP SDK, whose package name is `mcp/sdk`.
- **Ruby:** the helpers use the official `mcp` gem.

The PHP install also brings in Guzzle 7:

```bash
composer require "anthropic-ai/sdk" "guzzlehttp/guzzle:^7" "mcp/sdk"
```

Ruby adds both gems in one line:

```bash
bundle add anthropic mcp
```